# Decision guide: acting on an OpenShell `/wait` result

Under NVIDIA's OpenShell Policy Advisor guide (v0.1.2), an agent whose network request was denied proposes the smallest policy change that permits the user's task, avoiding broad new network access. The developer makes the decision, and the agent does not attempt to get around policy. To learn the outcome, the agent calls this endpoint on `http://policy.local` instead of polling the proposal:

```
GET /v1/proposals/{chunk_id}/wait?timeout=<seconds>
```

The call blocks until a decision arrives or the timeout ends, with 60 seconds as the default and values clamped to between 1 and 300.

**Approved, `policy_reloaded: true`.** The sandbox has already loaded the merged policy, so retry the denied action. If `policy_denied` appears again, re-read the denial, because the rule may not match the request. Failures of any other kind go to the user.

**Approved, `policy_reloaded: false`.** The approval exists, but the local sandbox did not observe the reload during the wait. Repeat the same `/wait` call one time with `timeout=30`. If the flag is still false, raise it with the user; blind retries and tight loops are both ruled out.

**Rejected.** Read `rejection_reason`, which the reviewer typed, and `validation_result`, the verdict of the gateway's prover. When either contains something, submit a revised proposal that answers that specific feedback. When both are empty, draft something materially different or ask the user.

**Pending, `timed_out: true`.** The timeout passed without a decision, so call `/wait` again.

**Any non-2xx response.** Report it to the user, and leave the denied action alone until there is an approval.